For a capacity dashboard, Hannah, a site reliability engineer at a news publisher, wants to show the traffic caps that apply to her whole Anthropic organization. Her manager also asks for an edit button beside each row.

The display part is a single beta call in the Anthropic TypeScript SDK: `client.beta.organization.rateLimits.list`. It sends GET /v1/organizations/rate_limits and returns `BetaOrganizationRateLimitsPageCursor`.

```ts
// client: the SDK client; params: the request parameters
const limits = await client.beta.organization.rateLimits.list({ ...params });
```

The edit button has no matching method at this level, because `list` is the only method of the organization-level rate limits resource. An `update` method exists one level down, on the workspace-level resource `client.beta.organization.workspaces.rateLimits`, where `update(rateLimitID, { ...params })` changes one rate limit of a workspace. Hannah shows the organization rows as read-only and puts edit buttons only on workspace rows.